**Q: Do plugins work in incognito chats? One I uploaded myself is missing, but our company's plugin seems to be there.**

It depends on where the plugin came from. In an incognito chat in Claude Desktop on third-party platforms (3P), these don't load:

- Plugins that you uploaded
- Plugins that you installed from a marketplace that isn't your organization's

Your organization's plugins do load, and so do plugins from its marketplaces. Their hooks receive prompts and tool results, as in any chat, so going incognito doesn't hide your prompts from those hooks. What incognito does is keep the chat out of your history and search and leave memory unused. The feature needs Claude Desktop 20.10192.0 or later and `incognitoChatsEnabled` set to `true`.